On a platform team, an operations lead has started letting AI agents work unattended for long stretches. Each run comes back with its own helper scripts and habits, and someone must connect the results to the team's normal tooling. Datadog met the same pattern, as reported in a claude.com article dated July 21, 2026.

With approaches like Claude Managed Agents, Datadog's sessions ran longer, sometimes for days. Each agent invented its own tools, its own glue code and its own conventions. The agents became significantly more useful, but they needed humans to bridge the gap between agent execution and tools designed for humans.

Datadog's response was Temper, a kernel to which agents submit specifications. VP of engineering Sesh Nalla says the agent "no longer needs to keep inventing disconnected tools for every local need."